**What each item in a thread stream can be**

Each server-sent event on a Managed Agents thread stream in the Claude API (beta) is one of 44 possible event types. A user message arrives as `BetaManagedAgentsUserMessageEvent`, a user interrupt as `BetaManagedAgentsUserInterruptEvent`, and a user's tool confirmation as `BetaManagedAgentsUserToolConfirmationEvent`, with 41 other types alongside them. The Stream Session Thread Events endpoint groups all of these alternatives under one returned type, `BetaManagedAgentsStreamSessionThreadEvents`.